A tool runner that resumes a turn on a message thread (beta) in the Anthropic Python SDK also runs the tool calls from earlier in that turn. Those calls are not in the message it yields, and they run even after a `break`. The exception is calls that were in the `deferred_tool_calls` of an earlier runner on the same thread when you left its loop early. To pick which calls run, finish the turn with `send()` and answer its calls in `thread.messages` yourself.